A standard seat on the Claude Team plan had two prices as of Anthropic's update of January 28, 2026. With the annual discount, it cost $20 per month. Billed monthly, it cost $25 per month. Standard is one of the plan's two seat types, the other being premium, and these figures were part of the lower pricing that Anthropic announced for the Team plan on that date.